**Approve, run or skip: sorting incoming tool calls**

When a Claude Managed Agents session has async tools on (the agent continues while tool calls are open), a Python client sorts each call the moment it shows up. Some calls need a decision, so they go to an approval thread. A permitted custom tool, meaning one that the client's own code executes, goes to a worker thread. Refused calls are never run. These three outcomes correspond to `"ask"`, `"allow"` and `"deny"` in the field `event.evaluated_permission`, which the client inspects on these event types:

```python
event.type in ("agent.tool_use", "agent.mcp_tool_use", "agent.custom_tool_use")
```